**`InputSchema`, `jsonschema:` tags and annotated classes compared**

`InputSchema` in C#, `jsonschema:` struct tags in Go and annotated input classes in Java all yield a tool's input schema, the JSON schema of its parameters, for the beta tool runner in Claude's SDKs. They differ in who writes it. The documented C# pattern has the developer fill in `InputSchema` on the `BetaTool` definition manually. The Go SDK reflects on the tagged struct, and the Java SDK derives the schema from the class.

```csharp
["a"] = JsonSerializer.SerializeToElement(new { type = "number" }),
```

```go
A int `json:"a" jsonschema:"required,description=First number"`
```

```java
@JsonPropertyDescription("First number")
public double a;
```